**`require_auth=scram-sha-256` or `sslmode=verify-full` on each password connection**

`require_auth=scram-sha-256` is one of two options that keep an impostor host from collecting the database password of self-hosted Claude Managed Agents 0.20.0. It works only if the database and any pooler support SCRAM authentication. The other option is `sslmode=verify-full`. Every connection string that uses a password needs one of them, although the Docker Compose stack's own string requires no change. Strings that you wrote yourself need a further check for forms that stop the server from starting.